**When Claude Code theme sounds are limited**

Theme sound from a Claude Code mod, meaning its background `ambience` and its event `cues`, is cut back in three situations in the Claude Desktop app's Code tab (v2.1.329 or later):

- A permission prompt or a question is waiting: only `cues.ask` can play until it is answered.
- Dictation, a voice call, or a reply read aloud is in progress: ambience and cues are silent until it ends.
- The window lacks focus: only `cues.done` can play until the user clicks in the window.